**The scVI steps of the scvi-tools quick installation test**

The quick installation test in the bio-research plugin's scvi-tools environment setup reference (GitHub repository anthropics/knowledge-work-plugins) exercises the scVI model class, `scvi.model.SCVI`, on sample data held in `adata`. It registers the data with `setup_anndata`, using the `counts` layer and `cell_source` as the batch key. It then creates a model with `n_latent=10` and trains it for one epoch to confirm that training works.

```python
scvi.model.SCVI.setup_anndata(adata, layer="counts", batch_key="cell_source")
model = scvi.model.SCVI(adata, n_latent=10)
print("Model created successfully")

model.train(max_epochs=1)
print("Training works!")
```